**`BetaManagedAgentsUserToolResultEvent` (List Events, Amazon Bedrock, beta)**

`BetaManagedAgentsUserToolResultEvent` is one of the event objects that the Managed Agents List Events endpoint on Amazon Bedrock can return in `data`. It is defined as the event a client sends to provide the result of an agent-toolset tool execution. The definition makes it valid only on `self_hosted` environments, in which the client, rather than the server, executes sandbox-routed tools. For Bedrock sessions, the definition of `agent.tool_result` adds that clients cannot send either `user.tool_result` or `agent.tool_result`.